**SDK message thread helper: seven languages, one behavior**

The SDK message thread helper exists in Python, TypeScript, C#, Go, Java, PHP and Ruby, and it behaves the same in each. It wraps message threads, the beta Messages API feature that stores a conversation server-side. Beyond sending a turn, its capabilities include `append`, `update`, `fork`, `params`, streaming a turn, a tool runner on the thread, and structured output. Only recent releases have it, such as Python `anthropic` 2.2.0 or PHP 1.2.0. The Rust SDK offers the `thread` parameter without a helper.